`anthropic-storage-broker-*` is the role-name pattern a caller must match to assume the ingest, read, maintenance, media-erasure or verify role in Anthropic's Enterprise Frontier Safeguards (EFS) CloudFormation template for a customer-held Amazon S3 bucket. These trust policies name one AWS account and check the caller's organization:

```yaml
Principal: {"AWS": "arn:aws:iam::804820989669:root"}
```

```yaml
aws:PrincipalOrgID: o-xxxxxxxxxx
```

```yaml
ArnLike: {"aws:PrincipalArn": "arn:aws:iam::804820989669:role/anthropic-storage-broker-*"}
```

`o-xxxxxxxxxx` is a placeholder for Anthropic's AWS organization ID that appears in the review-only copy in Anthropic's documentation. That copy must not be deployed; use the file that the Claude Console provides.